**Adding a list of content blocks to a Claude API request in Java v3**

To add a message built from blocks with Anthropic's Java SDK v3 (API version `2026-10-21`), call `addUserMessageOfContentBlockParams` for a user turn or `addAssistantMessageOfContentBlockParams` for an assistant turn. These replace `addUserMessageOfBlockParams` and `addAssistantMessageOfBlockParams` from v2, plus the beta forms ending in `OfBetaContentBlockParams`. The renames apply to the builders of `MessageCreateParams`, `StructuredMessageCreateParams`, `MessageCountTokensParams`, and `BatchCreateParams.Request.Params`. The system role follows a different pattern: `addSystemMessageOfBlockParams` and `addSystemMessageOfBetaContentBlockParams` both become `addSystemMessageOfBlocks`.